Since the new outbound rules went in, a frontend lead's Claude sessions can't install a plugin, and the test suite can't fetch its dependencies. Her company runs a Claude Code self-hosted environment (public beta, Team and Enterprise plans), where cloud sessions execute on runners inside its network.

Two egress entries apply. The first is `registry.npmjs.org` on port 443. It is needed when a session installs a plugin, both to fetch npm-source plugin packages and to install a plugin's Node.js dependencies. It is also needed when an MCP server launched with `npx` runs.

The second covers her builds. When sessions install dependencies to build or test repositories, they need an internal mirror of the package registries those builds use, or the registries themselves. The port is 443 or the mirror's own port. She asks the operator to allow both.